After calculating a price, a window cleaning company's chat widget pastes the pricing system's raw output into the chat and goes silent. Customers see field names and numbers, and nobody tells them how to book.

What should happen at this point is laid out in the car insurance example of Anthropic's customer support agent guide. Once the quote generation API tool returns, Claude receives the response information, synthesizes it into a natural response, and presents the quote to the user. The conversation continues from there: Claude answers follow-up questions as needed, guides the customer to the next steps in the insurance process, and closes out the conversation.

To mirror this, the developer hands the pricing result back to Claude instead of displaying it directly, and extends the planned interaction with turns for follow-up questions, booking guidance and a closing message.